Before a grant committee releases funds, a university lab must say what it will cost to categorize a very large set of survey answers with Claude Sonnet 5.6 (`claude-sonnet-5-6`). The lab's programmer multiplied estimated tokens by the base rates, $2 per million input tokens and $10 per million output tokens, and suspects that the total misses something. The job isn't urgent, and every request repeats the same long codebook.

Base rates are only part of Claude Platform pricing, which also includes batch discounts and prompt caching rates. The complete figures are on the Pricing page of the Claude Platform docs:

https://platform.claude.com/docs/en/about-claude/pricing

The programmer should take the batch discount and the caching rates from that page and rerun the estimate. The price of a cache read differs by model, so the figure must be the one listed for Claude Sonnet 5.6.